**We push roughly 40 million tokens a day, much of it cached. Is that the figure for "Input" when requesting higher limits on Claude Platform on AWS?**

It isn't. Under **Peak tokens per minute** in the **Request higher limits** form, **Input** and **Output** ask for your busiest minute rather than a daily total.

Subtract tokens read from the cache before filling in **Input**. For most models, cache reads don't count toward input-token limits, a behavior called cache-aware ITPM (input tokens per minute).

Whatever you enter applies to each model selected in **Which models?**. If one model needs different numbers, note them in **What are you building, and why do you need higher limits?**.